**PUT or PATCH: update methods compared in the Zoom Meetings API**

Update operations in the Zoom Meetings API do not share one HTTP method. The table draws on the endpoint inventory in the Zoom plugin's REST API reference (anthropics/knowledge-work-plugins), with paths relative to `https://api.zoom.us/v2`.

| Thing updated | Method and path | Operation ID |
|---|---|---|
| Meeting | `PATCH /meetings/{meetingId}` | `meetingUpdate` |
| Meeting status | `PUT /meetings/{meetingId}/status` | `meetingStatus` |
| Registration questions | `PATCH /meetings/{meetingId}/registrants/questions` | `meetingRegistrantQuestionUpdate` |
| Registrant status | `PUT /meetings/{meetingId}/registrants/status` | `meetingRegistrantStatus` |
| Livestream | `PATCH /meetings/{meetingId}/livestream` | `meetingLiveStreamUpdate` |
| Livestream status | `PATCH /meetings/{meetingId}/livestream/status` | `meetingLiveStreamStatusUpdate` |
| Poll | `PUT /meetings/{meetingId}/polls/{pollId}` | `meetingPollUpdate` |
| H.323/SIP device | `PATCH /h323/devices/{deviceId}` | `deviceUpdate` |

A `/status` ending does not settle the method: meeting status and registrant status take `PUT`, but livestream status takes `PATCH`. A poll is updated with `PUT`, even though the meeting that holds it is updated with `PATCH`.

Several of these paths also accept other methods. The meeting path answers `GET` (`meeting`) and `DELETE` (`meetingDelete`). The single-poll path answers `GET` (`meetingPollGet`) and `DELETE` (`meetingPollDelete`). `GET` on the questions path lists them (`meetingRegistrantsQuestionsGet`), and `GET` on the livestream path returns livestream details (`getMeetingLiveStreamDetails`). For H.323/SIP devices, `DELETE /h323/devices/{deviceId}` removes one (`deviceDelete`), while `/h323/devices` lists devices with `GET` (`deviceList`) and creates one with `POST` (`deviceCreate`).